# Worked example: an activity panel built on the Claude Agent SDK for TypeScript

A developer is building a panel that shows what a Claude Code session is doing. The session uses shell commands and subagents, and the panel may attach after work has begun. The app runs SDK version 0.3.334 with `CLAUDE_CODE_FORK_SUBAGENT=0` set.

**The panel connects mid-call.** A Bash command is already running, and the panel missed its start. The next `tool_progress` heartbeat message solves this, because version 0.3.333 added a `description` field to the heartbeats of Bash, PowerShell, Agent and Monitor calls. The panel prints that text as the label for the running call.

**A shell command is reported.** A `task_notification` message arrives for a shell command. Version 0.3.334 added `duration_ms` to these messages, giving how long the command ran, so the panel shows the figure without keeping a timer of its own.

**A subagent starts another subagent.** The developer has to decide how to draw nested work. With `CLAUDE_CODE_FORK_SUBAGENT=0` set, version 0.3.328 made subagents wait for their own subagents by default. The panel draws the parent as waiting on its child.

**A subagent's output is linked.** The panel reads `output_file` from the subagent's `task_notification`. That field already named the output file of a background subagent, and version 0.3.331 changed it to name a foreground subagent's file as well. One code path in the panel handles both kinds.